# Decision guide: denying and retrying permissions with Claude Code hooks

Claude Code hooks are handlers that run automatically on lifecycle events. Command hooks usually block an action by exiting with code 2, but the two permission events don't follow that habit. Match your goal to the right mechanism.

**You want a command hook to deny a permission request.** Use the `PermissionRequest` event and return the denial through the JSON `decision` object. Exit code 2 isn't read as a decision on this event, so it can't deny the request. For a JSON decision, the hook exits 0 and prints only the JSON object to stdout.

**You want a web service to deny the request or block a tool call.** Use an HTTP hook. These hooks communicate through HTTP status codes and response bodies rather than exit codes and stdout. The service answers with a 2xx status and a JSON body that carries the appropriate decision fields.

**You want to react after a denial.** Use the `PermissionDenied` event. The denial already occurred when the hook runs, so Claude Code ignores its exit code and its stderr. The hook can still return JSON with `hookSpecificOutput.retry: true`, which tells the model it may retry. Claude Code ignores `retry: true` for no-verdict denials.

**You want to stop the tool call with a plain exit code.** Use a `PreToolUse` command hook, where exit code 2 blocks the call.

| Goal | Event or hook type | Signal |
| :- | :- | :- |
| Deny a request | `PermissionRequest` | `decision` object |
| Decide from a service | HTTP hook | 2xx plus JSON decision fields |
| Permit a retry | `PermissionDenied` | `hookSpecificOutput.retry: true` |
| Block a tool call | `PreToolUse` command hook | Exit code 2 |